Workload Identity Federation, the feature that authenticates workloads to the Claude API with short-lived OIDC tokens instead of long-lived API keys, works with seven named sources of identity. They are AWS IAM, Google Cloud, GitHub Actions, Kubernetes, Microsoft Entra ID, Okta, and SPIFFE. Anthropic states that all of these work with the feature.